**Is a small uptick worth bolding?**

*Round three of my Claude API eval hillclimb scored slightly above round two, and I'd love to show it off in bold on the extra results page I generate next to `report.html`. Any rule about that?*

It depends on whether the gain clears noise. A hillclimb tries one change after another against the same eval, and small differences between rounds can be noise. On an extra results page, colour and bold are reserved for changes that clear it. A difference that doesn't stays in plain type. Separately, each score needs its qualifier right beside it: either its interval or the words "within noise". If round three's gain falls inside the noise, leave it unbolded and label it that way.